**Only want the federation rules tied to one issuer. Server-side filter, or do I filter myself?**

The server can filter for you. `GET /v1/organizations/federation_rules`, the List Federation Rules endpoint in the Claude API's beta organization API, takes an optional string query parameter named `issuer_id`. When you supply it, the response is limited to rules that reference that federation issuer.

```bash
curl "https://api.anthropic.com/v1/organizations/federation_rules?issuer_id=$ISSUER_ID" \
    -H 'anthropic-version: 2026-10-21' \
    -H "Authorization: Bearer $ANTHROPIC_API_KEY"
```

Archived rules stay excluded unless you also pass `include_archived=true`. The bearer value must be an OAuth access token with the `org:admin` scope, not an Admin API key.